The Product Hunt plugin, according to its Claude marketplace listing, supports discovering and researching software. The listing names three research activities. Users can compare tools on the basis of community ratings and reviews, they can browse past leaderboards, and they can build a shortlist of recent startups for investment research. This work draws on more than a decade of Product Hunt launch history.